# Decision guide: wait, or contact Anthropic about a Claude directory submission?

A submission to the Claude directory, whether a plugin bundle or an MCP connector, has a single status in the developer portal at claude.ai/directory/manage. It tells you whether Anthropic is working on the submission, whether you are expected to act, or whether the listing is live. Read it before you write to anyone.

**Does a plugin bundle show Scanning?** Anthropic acts next. The security scan is waiting to start or is running, and nothing is required of you. An attempt that fails on GitHub's side or Anthropic's gets retried by the directory.

**Does the submission show In review?** This too is Anthropic's turn. For a plugin bundle, a reviewer is checking the listing and the decision will appear on the plugin's page. If the version was held, the status card names the category it's held for.

**Has it taken longer than you expected?** Review time isn't fixed, so there is no set duration to measure against.

**Is nothing waiting on you, and you still need an answer?** Choose the channel by submission kind:

| Submission | Channel |
| :- | :- |
| Plugin bundle | Open the plugin in the portal, open its menu, and select **Get help** or **Contact Anthropic** |
| Plugin bundle, by email | `directory@anthropic.com`, where replies can be delayed |
| MCP connector | `mcp-review@anthropic.com` |

Whichever channel you use, give the listing's name, the organization you submitted from, and the status the portal shows.